**How to check in after updating to Claude Code 2.1.345**

This short routine catches the problems most likely to show up on the first day with the December 10, 2026 release.

**1. Confirm the version.**

```
claude --version
```

**2. Read what changed.** Inside a session, run `/changelog`. This release gave that name to the command previously called `/release-notes`, and the old name continued to work. It shows what's new since your last update, and you can search it, for example for the name of a setting your team depends on.

**3. Try signing in, if your organization uses Workforce Identity.** Workforce Identity sign-in for Vertex AI was added to `/login` in this release for organizations managed in Anthropic's Enterprise Admin Console, replacing gcloud. It came with a prerequisite that only an admin could meet: the redirect address ending in `/gateway-sign-in/callback` had to be registered with the identity provider before people updated. If sign-in fails after your update, ask your admin whether that address was registered.

**4. Run a Java tool in the sandbox, if you use one.** The sandbox was changed to find `@anthropic-ai/sandbox-runtime` by looking on your PATH. The sign of trouble is Java tools losing the network. The remedy is to reinstall `@anthropic-ai/sandbox-runtime` with the option `--prefix ~/.npm-global`, then run the tool again to confirm that it connects.